Manual data entry was reported by 79% of manufacturers in a 2025 Manufacturing Leadership Council survey. The number appears as evidence for Anthropic's claim that gathering information can take up much of a manufacturing team's day. Anthropic made that claim on November 12, 2026, when it introduced a plugin in which Claude carries each process to the point of a person's review, called Claude for Manufacturing.